Turning on log collection in a mobile Zoom app starts with `enableLog = true` on both platforms, but the second setting differs. Android's example adds a log size of 5 MB on `ZoomSDKInitParams`:

```kotlin
val initParams = ZoomSDKInitParams().apply {
    enableLog = true
    logSize = 5 // MB
}
```

On iOS the second setting is a file prefix, placed on `MobileRTCSDKInitParams`:

```swift
let initParams = MobileRTCSDKInitParams()
initParams.enableLog = true
initParams.logFilePrefix = "zoom_sdk"
```

These examples appear in "SDK Logs & Troubleshooting", a reference in the Zoom plugin of Anthropic's knowledge-work-plugins repository.